A teaching assistant is preparing a live demo of an example agent's cash calculator and cannot remember which number goes first on the command line. The calculator is `simple_calculation.py`, the runway and burn rate script of the Chief of Staff agent in Anthropic's claude-cookbooks repository, and the agent's CLAUDE.md context file spells out the order.

The script takes two arguments. The total runway amount comes first, and the monthly burn, the amount spent each month, comes second:

```bash
python scripts/simple_calculation.py <total_runway> <monthly_burn>
```

CLAUDE.md gives this example call:

```bash
python scripts/simple_calculation.py 10000000 500000
```

Those two values match the sample data for TechStart Inc, the made-up company in the same file, which lists $10M of cash in the bank and a monthly burn rate of ~$500,000. The example writes both numbers as plain digits, without dollar signs or commas.